**Q: Approval came through and Anthropic sent us a tar file. What is it, and what do I do with it?**

That file is the Terraform module for your buckets. The Anthropic account team sends it once your organization is approved as a platform for Enterprise Frontier Safeguards (EFS, in beta) on Claude models on Google Cloud (Google managed). The buckets are where EFS stores retained prompts and responses for the customers you serve.

Extract it into a folder named `module`:

```bash
mkdir module && tar -xf download.tar -C module
```

After unpacking, open `module/cms-setup/README.md` inside the module and check the files the way it describes.